A site reliability lead named Tomás had a PagerDuty key ready for Claude Tag and was drafting a long note explaining to Claude how requests to the paging service should be made. He wondered whether there was a ready-made alternative.

There is: the PagerDuty plugin from Anthropic's plugin marketplace. The Claude Tag PagerDuty connector supplies the credential and calls PagerDuty's HTTP API, and the plugin is meant to be paired with it so Claude knows how to call that API.

Tomás can get the plugin in one of two ways. When the connect form offers to include the PagerDuty plugin, he leaves that box selected. When the form makes no such offer, he adds the plugin on the **Skills and plugins** tab in the Claude Tag settings.